`resume` is the Claude Agent SDK option that the follow-up run sets in the Claude Cookbook's scheduled repository reviewer (Python). The recipe's `run_review` function passes the first run's `session_id` through to it and uses the follow-up schema. The follow-up prompt's first instruction is to list the repository's files again. Skip that step and a resumed agent can answer from the files it read earlier and never notice a new one.

```python
second = await run_review(
    repo=REPO_DIR,
    label="run-2",
    prompt=FOLLOW_UP_PROMPT,
    schema=FOLLOW_UP_REVIEW_SCHEMA,
    max_turns=FOLLOW_UP_MAX_TURNS,
    resume_session_id=first.session_id,
)
```